**Waiting up to 40 seconds after the connection comes back**

When a network dropped briefly and then returned, Claude Code could take as long as 40 seconds to try again. For users without hooks set up, that delay shrank to a matter of seconds on January 5, 2027. The release responsible was Claude Code 2.1.359, which listed the change as improved recovery from short network outages.